**Why Claude may be unavailable on the day seats change**

Users in a Claude Enterprise org with Standard or Premium seats may find Claude unreachable for the period in which their org is being switched to the consumption model. No admin starts this switch. Anthropic does the work by hand on the scheduled date and converts all of the old seats into Claude Enterprise seats. The interruption is an expected part of the Claude Enterprise seat migration.